Finding out which deals a user has on Intralinks' dealmaking platform, looking at one of those deal records, and then moving through or searching the folders of its data room are all tasks Claude can carry out with a marketplace connector. The connector that supports listing and inspecting deal records and browsing and searching data room folder structures is the Intralinks DealCentre AI MCP server.